# How to authenticate MCP servers in Claude Code

Claude Code, Anthropic's agentic coding tool for the terminal, gained several aids for signing in to MCP servers between versions 2.1.186 and 2.1.193. The steps below use them in order.

**1. Find out which servers need attention.** Since version 2.1.193, Claude Code shows a notice at startup when MCP servers need authentication. The notice points at `/mcp`, the interactive MCP menu.

**2. Sign in from the command line if you prefer.** Version 2.1.186 added two CLI commands that authenticate a server without opening the interactive `/mcp` menu:

```bash
claude mcp login <name>
claude mcp logout <name>
```

Replace `<name>` with the name of the MCP server. The same release added `--no-browser` stdin redirect support, which lets you complete authentication over SSH.

**3. Expect a different prompt on a headless machine.** From version 2.1.191, headless environments skip the browser popup and go straight to the paste-the-URL prompt. OAuth discovery and token requests also retry once after a transient network error.

**4. Allow for brief network faults after connecting.** Capability discovery means the calls `tools/list`, `prompts/list` and `resources/list`. Version 2.1.191 made these calls retry transient network errors with short backoff.

**5. Let the auth helper recover by itself.** Some servers authenticate through `headersHelper`, an MCP auth helper. As of version 2.1.193, the helper re-runs and reconnects automatically when a tool call returns 401 or 403.